**Q: I use Managed Agents from TypeScript. Which SDK releases brought the web fetch URL setting and the multiagent features?**

Those were two consecutive releases of the Anthropic TypeScript SDK. Version 0.132.0 (2026-10-07) added `url_sources` to the config of the Managed Agents `web_fetch` tool. Two days later, version 0.133.0 (2026-10-09) added workflows, multiagent configuration and thread status filtering to Managed Agents.

If you only need `url_sources`, 0.132.0 is enough. For workflows, multiagent configuration or filtering threads by status, install 0.133.0 or later.